The PHP developer behind a vintage-camera repair shop's assistant has written "only use these websites" into its instructions. He would prefer a setting, and he is unsure whether one list of sites covers both looking things up and opening pages.

In Claude Managed Agents (beta), each web tool takes its own allowlist through `allowed_domains`, which PHP and Java spell `allowedDomains` and C# and Go spell `AllowedDomains`. Anthropic recommends setting it on both tools, with a different question behind each list:

- On `web_fetch`, list only the sites the agent needs. Here that is the shop's own parts catalog and one service-manual archive.
- On `web_search`, list the sites you want results from, such as the collector references the shop trusts.

Both tools run on Anthropic's servers, so even with a self-hosted sandbox his firewall would not limit them.